A procurement lead at an engineering firm is preparing a new contract for Claude. She remembers that a partner company bought chat-only access for some staff and a higher tier for others, and she drafts a request with the same mix. That mix can't be ordered any more. All new Claude Enterprise plans use the single Enterprise seat billing model, in which there is one seat type, a seat fee for access, and separate usage charges. Chat-only seats and Standard/Premium seats are no longer available for new contracts. Her request should list a number of Enterprise seats and plan separately for usage. The partner company's arrangement is temporary too: both legacy plan types, the one with Chat seats and the one with Standard and Premium seats, transition to the single Enterprise seat at their next renewal.